An engineer building a lesson-planning app for teachers inherits a Claude Messages API request that produces classroom slides. Before changing it, he wants to know what each of three fields in this Python snippet controls:

```python
container={
    "skills": [{"type": "anthropic", "skill_id": "pptx", "version": "latest"}]
}
```

This is one entry in `container.skills`, the list of Agent Skills that Claude can use. Agent Skills add specialized expertise, such as creating presentations. The value `"anthropic"` in `type` marks the Skill as managed by Anthropic. The `skill_id` field identifies the Skill, and `"pptx"` is the identifier of the PowerPoint Skill. Setting `version` to `"latest"` picks the most recently published version of that Skill.

The entry therefore asks for Anthropic's PowerPoint Skill in its newest published version. The same request also has to enable the code execution tool in `tools`.